`unrestricted` networking is a mode for cloud environments in Claude Managed Agents (beta). It lets code in the sandbox send requests to any host on the internet, apart from hosts on a general safety blocklist. That blocklist is not an allowlist. It removes the hosts it names, but it places no limit on which other sites the agent reaches, and it does not control what the agent does on those sites.